# Where a policy is enforced in Claude Code: skill, hook, pull request

A skill in Claude Code is a folder with a `SKILL.md` file that tells Claude what to do for a kind of task. It is an advisory control, because nothing forces a session to comply with it. A hook is a command that Claude Code runs on each action that matches it, and it supplies the deterministic layer behind the skill.

Claude Academy's `secure-api-review` example, set in an insurer's repository, shows the layers working together. Rule 4 of that skill says that fields tagged `pii` in the OpenAPI schema must never appear in logs or error messages. One script, `scripts/check-endpoints.sh`, tests the rule in three places. The skill tells Claude to run it, a hook runs it after edits to endpoint files, and a pull request check runs it again.

The hook is a `PostToolUse` hook, which means the edit has already happened when the hook starts, and the hook has no way to reverse it. Its script writes an explanation to stderr and exits with code 2. That exit code places the explanation in front of Claude, which can then correct the offending line.

The hook's matcher is `Edit|Write`, and such a hook stays silent when a shell command rewrites the file. The required check on every pull request exists to close that gap, since it catches whatever reached the branch another way.

One kind of hook does not belong in the build phase. A hook that requests human approval goes with the gates of Stage 5: Deploy in the AI-native SDLC playbook, because an approval prompt during the build returns a person to the critical path of every session running in parallel.